Two identifiers sit in a handover note on Kenji's desk, one starting with `tcrt_` and one starting with `tnl_`. He is new to the on-call rotation and has to look up a certificate, but he is unsure which value goes where in the URL.

The prefixes settle it. Get Tunnel Certificate, an endpoint of the Claude Tunnels API, takes two path parameters, both strings. `tunnel_id` is the ID of the tunnel and looks like `tnl_...`. `certificate_id` is the ID of the certificate and looks like `tcrt_...`. The tunnel comes first in the path:

```
GET /v1/tunnels/{tunnel_id}/certificates/{certificate_id}
```

Kenji places the `tnl_` value after `/tunnels/` and the `tcrt_` value after `/certificates/`. The Tunnels API is in research preview, may change without a deprecation period, and requires the `anthropic-beta: mcp-tunnels-2026-06-22` header on his request.